Claude Code "can burn 100K+ tokens searching Datadog, Braintrust, databases, and source code," said a customer quoted in Anthropic's announcement of 1M context for Claude Opus 4.6 and Sonnet 4.6. After that, the customer said, compaction (the condensing of a session's context) kicks in and details vanish. With 1M context the same person can search, re-search, aggregate edge cases, and propose fixes, all in one window.